**Annotated example: a filled-in analyzer prompt**

In eval hill-climbing, a Claude-powered app is changed and rescored on a fixed eval each round, and an analyzer subagent can propose the change. Below is a condensed prompt for an invoice-extraction app, with illustrative metric names and numbers.

```
Here is the current system prompt we are iterating on. Below are the
train-split rows from results.jsonl (each case's full grade dict) and
the corresponding transcripts. This round's target is field_accuracy
(higher is better); latency must not regress. Off-limits: the output
schema. The noise floor on field_accuracy is about ±2. Propose one
concrete change as a unified diff. Do not reference test cases.
```

**Inputs.** The analyzer receives the current artifact, the train rows with their complete `grade` dicts, and the transcripts behind them. It compares the worst cases on the target with a couple of the best, then names the one behavior that costs the metric most often.

**Framing.** Four items are always stated: the target metric with its direction, the guardrail metrics, the off-limits list, and the approximate noise floor (the movement below which keep-or-revert is mostly chance).

**Sizing.** The reply must count the cases showing the behavior and total what it costs, since a fix can gain no more than that. If a full fix would stay within ±2, the analyzer says so instead of proposing a change.

**Shape.** The diff may touch several places, provided that every hunk serves the one behavior. It is kept or reverted whole.

**Citations.** Each trace is quoted verbatim and tagged with `<vN>/traces/<case_id>_rep<k>.json`. When the full viewer built `report.html`, the analyzer also appends `report.html#tab=transcript&ex=<case_id>&cmp=<vN>&rrep=<k>`, which opens that rep directly.